**`/rest/api/3/` and `/rest/agile/1.0/`**

`/rest/api/3/` is the path prefix of the Jira Cloud Platform API, and `/rest/agile/1.0/` is the prefix of the Jira Agile API. Both are appended to the site URL. The endpoint reference in the `jira-api` skill (Jira plugin, Anthropic's anthropics/claude-tag-plugins repository) gives these two prefixes and links Atlassian's official documentation:

```
https://developer.atlassian.com/cloud/jira/platform/rest/v3/
https://developer.atlassian.com/cloud/jira/software/rest/
```

The first link goes with the Platform API and the second with the Agile API.